How many participants a theme covers, what it is about, which quotes back it up and what it means for the product are the four things recorded for every research theme. The count goes under Prevalence as "X of Y participants", the description under Summary, the direct quotes under Supporting Evidence with a numbered participant label in the form P[X], and the product meaning under Implication. Anthropic's Design plugin sets this structure in the output template of its `/research-synthesis` skill.